**Q: I don't want a 5-hour limit on one of our Claude for Government organizations, so I was going to type 0 in that box. Zero means unlimited, right?**

No, zero does the opposite. In Claude for Government, a spend cap of $0 refuses the organization's requests billed to its billing account, and it keeps refusing them until a tenant administrator raises or clears the cap.

To have no limit on a window, leave that cap blank. In your case, leave the **5-hour cap** empty, enter a dollar amount in the **7-day cap** if you want one, and click **Save caps**. If $0 has already been saved by mistake, clearing it takes effect immediately. Entering $0 makes sense only when you intend to stop the organization from drawing on the account.